**Getting a final go-ahead before the trip is booked**

Marcus develops an assistant integration for a tour operator. Customers pick a Barcelona package in chat, and he wants them to see the total and choose extras before anything is reserved.

Elicitation in the Model Context Protocol (MCP) suits this: it lets his server pause a request and ask the user for structured input. In protocol version `2026-07-28`, the server's `InputRequiredResult` carries an `elicitation/create` request whose parameters hold the trip summary and the fields:

```json
{
  "mode": "form",
  "message": "Please confirm your Barcelona vacation booking: flights June 15-22, beachfront hotel, total $3,000.",
  "requestedSchema": {
    "type": "object",
    "properties": {
      "confirmBooking": { "type": "boolean" },
      "seatPreference": {
        "type": "string",
        "enum": ["window", "aisle", "no preference"]
      }
    },
    "required": ["confirmBooking"]
  }
}
```

Marcus can add fields for room type and travel insurance in the same way. As the booking progresses, his server can also elicit traveler details for the flights, special requests for the hotel, or emergency contact information.